**From release archive to running server: what has to succeed first**

Self-hosted Claude Managed Agents is available by request through an Anthropic account team, and it can be started on one machine with Docker Compose. That Compose stack, which is for development and not for production, consists of the server, its PostgreSQL database, and workers that run each session in its own sandbox container. Several conditions must hold before the server starts.

The first concerns the download. A current release archive contains a `compose` directory. When that directory is absent, the archive holds an earlier release, the Docker Compose quickstart's commands will not match it, and the account team can supply the current one. Moving a deployment that is already running to the current release is a separate upgrade procedure.

The second concerns `.env`. Compose may halt with `required variable CMA_PG_USER is missing a value`. A new install resolves this by adding one line to `.env`:

```text
CMA_PG_USER=cma_server
```

After that, `docker compose up --build -d` is run again. An existing stack that is being upgraded must not receive this line, because upgrades have their own fix for a missing `CMA_PG_USER`.

The third is the database schema. A one-time container named `migrate` creates the tables, and the server does not start until that container has exited with status `0`.

Each part of the stack writes its own log, so the symptom determines which one to read:

```bash
docker compose logs migrate         # the server never comes up
docker compose logs -f cma-server   # readiness stays degraded, turns fail, or the database check fails
docker compose logs sandbox         # the workers
```